One big `try` surrounds the whole action loop in a Python script for a theater box office, where Claude Opus 5.5 releases held seats in a desktop ticketing program. Any exception throws away the replies gathered so far.

For the computer use toolset (`computer_toolset_20260801`) on the Claude API, move the `try` inside the loop and track failure with a flag:

```python
NOT_EXECUTED = "Not executed: an earlier computer action in this turn failed."

def process_tool_calls(response: Message) -> list[ToolResultBlockParam]:
    tool_results: list[ToolResultBlockParam] = []
    failed = False
    for block in response.content:
        if block.type != "tool_use" or block.toolset_name != "computer":
            continue
        result: ToolResultBlockParam = {
            "type": "tool_result",
            "tool_use_id": block.id,
            "toolset_name": "computer",
        }
        if failed:
            result["content"] = NOT_EXECUTED
            result["is_error"] = True
        else:
            try:
                result["content"] = handle_computer_action(block.name, block.input)
            except Exception as err:
                result["content"] = f"Error: {err}"
                result["is_error"] = True
                failed = True
        tool_results.append(result)
    return tool_results
```

`handle_computer_action` is the function that performs one action. An exception becomes an error result and flips `failed`, so later actions are answered without being run. The filter assumes that no other tool is declared.